**Missing sound or a file path in place of it: custom tool audio by language**

A Python developer whose custom tool returns sound data will find it removed from the tool result, with a warning in the log. A TypeScript developer doing the same will see Claude get a text block naming the file path where the SDK wrote the data to disk. Both outcomes are how the Claude Agent SDK processes `audio` blocks placed in a tool result's `content` array.